**Q: My understanding is that judge statistics and document drafting get handed off to two different products by the CoCounsel Legal research skill. Correct?**

Correct. The `cocounsel-legal:deep-research` skill directs analytics requests, such as "How often has Justice Scalia ruled in favor of…?", to Litigation Analytics on Westlaw. Requests for information about specific judges, attorneys, or parties go to Litigation Analytics as well. Drafting is handled differently: for legal documents, forms, or templates, Claude is told to suggest CoCounsel. Commands for the execution of tasks also lead to a CoCounsel suggestion. In all four cases Claude is to explain briefly that the Westlaw Deep Research skill isn't the right fit.